Wanjiru, a school IT coordinator, leaves a session running in the desktop app while she helps in a classroom. Jobs keep finishing and waking Claude up. When she returns an hour later, she notices that the hints about what to type next have thinned out, and she asks whether something broke.

Nothing is broken. Those hints are prompt suggestions, and Claude Code 2.1.349 changed how often they show. After 8 turns in a row that were started by background tasks, suggestions appear less often. The purpose is to save usage until you're back. The change applies in three places: cloud sessions, the desktop app and VS Code. Wanjiru's session passed the 8-turn mark while she was away, with every one of those turns triggered by a background task and none by a message from her.